**Q: How can I tell that founder-led selling has run out of road?**

Anthropic's Founder's Playbook gives three signs: user curves are flattening, customer acquisition costs are rising, and the pipeline only moves when the founder is personally involved. The guide explains that growth in the Idea, MVP and Launch stages often comes from founder-led selling, ranging from a well-timed Product Hunt post to personal relationships with early customers. Organic growth of that kind has a ceiling, and the guide says most startups hit it in the Scale phase. Most Scale-stage founders, it adds, reach that ceiling before they have ever had to build a real go-to-market function.